Every delegated task in a Claude Managed Agents (beta) multiagent session should spell out which files to read and where to write results. Consider a verifier asked to check an extractor's JSON output: unless the task gives the paths of the JSON file and the original document, the verifier has not been told where they are. The cause is how threads work. Each agent runs in its own thread with a separate conversation history, and what the threads have in common is the container and its filesystem.